**Onboarding note for an engineer joining a self-hosted Claude Managed Agents team**

Start with access. If your Claude Console organization has already been granted self-hosted Claude Managed Agents, sign in to the Claude Console at https://platform.claude.com and switch to that organization. If it hasn't, the request goes through your Anthropic account team.

Next, find out which inference provider the server uses. The inference provider is the service that answers the server's model calls, and the `inference.provider` setting names it with one of five values:

- `anthropic`, meaning the Claude API
- `bedrock`
- `vertex`
- `foundry`
- `gateway`, meaning a model gateway that you run, configured with an additional `format` setting

This value decides which features your agents actually get. Support can differ further by model and by region, so read the provider's own documentation as well. Do this checking before anyone picks or changes a provider, because an unsupported feature does not always produce an error.

The web tools show why. When the provider or gateway format lacks `web_search` or `web_fetch`, an agent simply runs without that tool. Nothing fails, and the tool remains listed in the agent's definition, so reading the definition tells you what was requested and not what the agent can use.

Three kinds of tool don't carry this risk: custom tools, MCP tools, and the tools that your workers run all work on every provider. That makes them the remedy for the gap above. An agent that needs the web on a provider without the relevant web tool can get it through a custom tool or an MCP server.